`FireManagedEvent` and `FireDataEvent` are the sample methods that the native callback handler calls to raise .NET events, in the C++/CLI callback pattern of the Zoom plugin's Windows Video SDK guide. Both sit under `internal:` in the managed wrapper class. The events themselves, `SomethingHappened` and `DataReceived`, are declared under `public:` for C# code to consume.

```cpp
public ref class ManagedWrapper {
public:
    event EventHandler<EventArgs^>^ SomethingHappened;
    event EventHandler<DataEventArgs^>^ DataReceived;

internal:
    void FireManagedEvent(int code, String^ message);
    void FireDataEvent(array<Byte>^ data);
};
```